# Code review: a shell script that approves Claude API spend limit increases

A teammate's script grants a member a $500.00 limit through the Claude API's Approve Spend Limit Increase Request endpoint. The admin running it plans to tell the member in person, so no email should be sent. The draft:

```bash
curl https://api.anthropic.com/v1/organizations/spend_limit_increase_requests/$SPEND_LIMIT_INCREASE_REQUEST_ID/approve \
    -H 'Content-Type: application/json' \
    -H "Authorization: Bearer $ANTHROPIC_API_KEY" \
    -d '{"amount": 500}'
```

**The route is right.** Approving a pending request is a POST to `/v1/organizations/spend_limit_increase_requests/{spend_limit_increase_request_id}/approve`, with the request ID as the path parameter. Omitting `anthropic-version` is allowed, because that header is optional here.

**The amount is wrong twice.** First, `amount` is a string and the draft sends a JSON number. Second, it counts minor units. In USD those are cents, so `"500"` would be $5.00. The value for $500.00 is `"50000"`, a non-negative integer with no decimal point.

**The email would still go out.** Anthropic emails the requester on approval unless `suppress_notification`, an optional boolean, is set.

The corrected body:

```json
{
  "amount": "50000",
  "suppress_notification": true
}
```

**Parsing the reply needs care.** The author also intends to read `spend_summary.period_to_date_spend` as an integer. That field is the member's spend so far in the current period, also in minor units, but metered usage is not rounded to whole cents. Values such as `"12050.5"` occur, with up to three decimal places, so it needs a decimal parser. The script should also avoid treating `"0"` as proof of no spend, since the field reads `"0"` when the spend reading is temporarily unavailable.